`codacy-analysis-cli` is a skill in the Codacy plugin for Claude Code. It uses the Codacy Analysis CLI, a command-line tool, to run static analysis locally, either on repositories or on specific files. The skill also takes care of the surrounding steps: installation, initialization, dependency management, dry-runs, and analysis with JSON output.